A genealogy site uses the Claude API to turn transcribed parish records into family-tree entries. Last month a change cut the bill, and the founder cannot say whether the entries got worse. What she lacks is a quality bar, which in the `/claude-api cost-optimize` workflow is the project's eval, test suite or outcome checks for its LLM calls. The workflow looks for one in Step 0, before any cost lever changes. Without it, savings cannot be told apart from regressions, because a smaller bill looks the same in both cases. If no such check exists, the report says so prominently, and the workflow asks the developer what outcome check they can provide.